**What fields come back after archiving a federation rule?**

Q: I want to log the response when we archive federation rules via the Claude API. What's in it?

A: In the example 200 response for the Archive Federation Rule endpoint, the object has `type` set to `federation_rule` and an `id` like `fdrl_01SDCCSbTxrXDpWc1phhtcfK`. Its other fields include:

- `name`, `description` and `attributes`
- `issuer_id` and `issuer_name`
- `oauth_scope` and `token_lifetime_seconds`
- `applies_to_all_workspaces`, `workspace_id` and `workspace_ids`
- `archived_at` and `archived_by_actor_id`
- `created_at` and `created_by_actor_id`
- `updated_at` and `updated_by_actor_id`

Keep in mind for your logs that archiving empties `workspace_id` and `workspace_ids`, and that archiving the same rule again returns the original `archived_at`.